**`result.serverToolUses` in a `turn.step` hook (Claude Code mods)**

`result.serverToolUses` shows the tool calls that the Claude API ran itself during a request, such as calls to the advisor tool. A Claude Code mod reads it in a JavaScript `turn.step` hook, which runs for each model request. Because Claude Code doesn't run these calls, no `tool.call` or `tool.check` hook fires for them. The field is absent when the response has no such calls, and it requires Claude Code v2.1.290 or later.

```javascript
on('turn.step', async function* ($, e, next) {
  const result = yield* next(e)
  if (result.serverToolUses) $.ui.log('The API ran tools itself')
  return result
})
```